Tool rounds are a major component of cost in a Claude app that uses tools. One measured cost decomposition found that a single additional tool round added roughly a third of the per-case cost, the cost of running one eval case. A prompt line that causes even one more round therefore deserves attention in a cost search. The one-third figure comes from a single decomposition and should be checked on the app's own eval.